Staff at an architecture practice sign in to the desktop app by typing a short code into a Microsoft web page. The office's IT manager would like to know what other ways exist and how to switch.

In Claude Desktop on 3P, which is Claude Desktop set up for a third-party inference provider, one key decides how Entra ID sign-in to Microsoft Foundry runs. It is `inferenceFoundryAuthFlow`, an enum available since version 1.19367.0 and labeled **Entra ID sign-in flow**. It accepts three values:

- `device-code`, the default, shows a code for the user to enter.
- `browser` signs the user in through the system browser, with no code.
- `broker` signs the user in through the operating system's identity broker and does not work on Linux.

The staff see codes because an unset key means device code. The manager sets `browser` or `broker` and adds that flow's redirect URIs to the Entra ID app registration.